**Q: I heard Anthropic says Claude Code's sandbox protects you even when a prompt injection succeeds. Did they really go that far?**

Yes, Anthropic made that claim in its October 8, 2025 article on Claude Code security. Describing the sandboxed bash tool, which limits Claude to specific directories and approved servers, Anthropic wrote: "Sandboxing ensures that even a successful prompt injection is fully isolated, and cannot impact overall user security." It added that a compromised Claude Code therefore can't steal your SSH keys or phone home to an attacker's server. Anthropic also said that effective sandboxing requires both filesystem and network isolation.